FactSet said its clients, which are institutional investors, asset managers, hedge funds and banks, increasingly want to run AI-assisted workflows directly against select sets of FactSet data. Partnering with Anthropic, FactSet said, lets it bring Claude into a hosted programmatic environment where those clients can reason over its foundational market data, research and analytics in the tools they already use. The company also reported that firm-wide Claude Code adoption across its engineering organization is accelerating how quickly it can ship those capabilities.